A site reliability engineer has to swap out an API token while several long agent runs are still going. She also wants to learn quickly when an automatic token renewal fails.

In Claude Managed Agents, rotating a vault credential means updating its secret value. The `display_name` can change too, as can `injection_location` on environment-variable credentials, while structural fields stay locked. Credentials are re-resolved periodically, so both rotation and archival propagate to sessions that are already running.

When an OAuth refresh fails, she diagnoses it through `…/mcp_oauth_validate`, which reports `valid`, `invalid` or `unknown`. For notifications, the webhooks are `vault.archived/deleted` for vaults and `vault_credential.archived/deleted/refresh_failed` for individual credentials. The `refresh_failed` event is the one that tells her a renewal went wrong.